To save disk space, Ayesha duplicates a huge repository with a trick that links files instead of copying them:

```bash
cp -al main-repo experiment
```

When she asks Claude Code to set up a separate working folder for a branch inside that copy, it refuses.

The separate folder is a git worktree. Claude Code 2.1.323 (November 12, 2026) changed worktree creation to refuse checkouts whose `.git` folders are links or hold hard links. The examples given were git-new-workdir layouts and `cp -al` copies. Ayesha's copy is the second kind, since `cp -al` fills the new `.git` folder with hard links.

The remedy is a plain clone. She clones the repository from its remote in the ordinary way with `git clone` and starts Claude Code in that clone, leaving the linked copy aside for worktree work.